Auditing her company's plugins, Chiara found two oddities. A plugin mirrored from a repository reported a version number different from the one in its manifest, and an old release from spring 2026 reported no number at all, though its manifest had a normal one.

Both match how the Claude Enterprise Plugins API populates `manifest_version`, the display form of a manifest's `version`. For a synchronized plugin, meaning one that gets its versions from a repository, the `version` in its `marketplace.json` entry can take the place of the manifest's own `version`. Chiara should compare the reported number with that entry.

The blank is a matter of dates. claude.ai began recording this field in August 2026, and any version stored before then has `manifest_version` set to `null`.